**Telling Amazon Bedrock which session to archive**

A value such as `sesn_011CZkZAtmR3yMPDzynEDxu7` uniquely identifies a Managed Agents session on Amazon Bedrock. To archive that session through the beta Claude API, the caller places the value in the URL path of `POST /anthropic/v1/sessions/{session_id}/archive`. No other part of the path varies, because the Archive Session endpoint defines just one path parameter. That parameter has the type string and the name `session_id`.